# Support Reply: Porting a Reasoning Feature to Claude Sonnet 5

> *Our tutoring app was built on an earlier Claude model. We set `budget_tokens` to control reasoning and `top_p` to control variety. We changed the model to `claude-sonnet-5` and now get a 400. What do we keep?*

Thanks for the details. Your message touches three separate points.

Start with `top_p`. Setting it on Claude Sonnet 5 returns a 400 error, and so does setting `temperature` or `top_k`. Swapping one for another will therefore not help. Remove `top_p` and check that no shared helper adds either of the other two.

Next, reasoning. What you were using is extended thinking, the manual mode on earlier Claude models in which the developer supplies `budget_tokens`. The thinking mode listed for Claude Sonnet 5 is a different one, adaptive thinking, in which the model itself decides how much to think. It is on by default for Claude Sonnet 5, so you do not need to switch it on. Your control is the `effort` parameter, which steers thinking depth. If you set nothing, Claude Sonnet 5 runs at `high` on the Claude API, and the default in Claude Code is `high` as well. You can choose a level for each workload, so your vocabulary drills and your geometry proofs need not share one.

Finally, consider the target before you finish the port. Claude Sonnet 5 came out on June 30, 2026 and now carries the status Active (legacy). You can still call it, and it will be retired no sooner than June 30, 2027. The current Sonnet model is Claude Sonnet 5.6, and Anthropic suggests that Claude Sonnet 5 users consider migrating to it.